**Q: On most charts I treat "Ready" as "the process started." Does it mean more for Claude Enterprise MCP tunnel pods on Helm?**

A: It does. For these pods, Ready means connected to Anthropic. That makes it the signal to watch after you point `tunnel.connectTokenSecret`, the Helm value naming the connect token's Secret, at a new Secret. Wait until the old pods are gone and each new pod is Ready.

Should the new pods fail to reach Ready, back out in three moves. Keep the old connect token, so don't have the Owner revoke it. Set `tunnel.connectTokenSecret` to the old Secret name, which you recorded before the switch. Then apply that change.